In a language-tutoring chat, a dictionary lookup takes a few seconds. The app fills the gap by saving a "One moment..." message to the history, which lands after Claude's lookup request and before the lookup's answer.

That placement breaks a Claude API ordering rule. The `user` message containing `tool_result` blocks has to come directly after the `assistant` message containing the matching `tool_use` blocks, and no other message may sit between the two. The fix is to show the waiting notice in the interface and leave it out of the messages sent to the API.

Async tools, where a slow custom tool's call is answered before the tool finishes, adjust the rule slightly. The first `tool_result` block for a call must still follow immediately, while subsequent blocks for that call belong in later messages.